Yuki's chat window for a language-tutoring app flickers oddly: each update replaces the bubble with a few stray words, and the earlier part of the answer vanishes. She had assumed every streamed update held the whole reply so far.

That assumption doesn't match the Claude Agent SDK. With partial messages enabled, stream events (`StreamEvent` in Python, `SDKPartialAssistantMessage` in TypeScript) contain raw Claude API events, not accumulated text. Each `text_delta` is only the newest chunk, and her code has to extract the deltas and add them up. In Python:

```python
reply = ""
async for message in query(prompt="List the files in my project", options=options):
    if isinstance(message, StreamEvent):
        event = message.event
        if event.get("type") == "content_block_delta":
            delta = event.get("delta", {})
            if delta.get("type") == "text_delta":
                reply += delta.get("text", "")
```

Here `options` is a `ClaudeAgentOptions` with `include_partial_messages=True`. Rendering `reply` after each chunk shows the growing answer.